Every leaf of Anthropic's Access Transparency transparency log (beta, Compliance API) is one event's documented fields in a deterministic serialization. Verification proves that the leaf fields of an event you hold equal, byte for byte, what Anthropic committed. The coverage has limits. A served field that belongs to no leaf version, `workspace_uuid` for instance, lies outside the proof. Likewise, a field introduced on events later is covered only from the point when a leaf version includes it.